**Output quality guidelines for a short story**

Output quality guidelines list the qualities that Claude's response should have. For a prompt about a character who discovers a hidden talent, the Claude Academy course Building with the Claude API suggests three. The story should be under 1,000 words. It should include a clear action that reveals the character's talent. It should also feature at least one supporting character. The first limits length, and the other two name elements that the story must contain.